Imagine one product with a C# service, a TypeScript server and a few Python scripts, all of which need answers from Claude. A first request can be made with cURL or the `ant` CLI, but each of these three codebases can also call the Claude API through a library written for its own language. Anthropic provides such libraries for Python, TypeScript, C# and other languages. On Claude Platform they are called client SDKs, and their reference material is found under Client SDKs.